**`ListPromptsResultResponse` in MCP 2026-07-28**

`ListPromptsResultResponse` is the type that the Model Context Protocol (MCP) specification, version 2026-07-28, assigns to a server's successful response to a `prompts/list` request. A client sends that request to learn which prompts and prompt templates a server has. The response carries three fields: `jsonrpc`, fixed at `"2.0"`; `id`, a `RequestId`; and `result`, a `ListPromptsResult` that holds the listing itself.

```ts
interface ListPromptsResultResponse {
  jsonrpc: "2.0";
  id: RequestId;
  result: ListPromptsResult;
}
```